# Design note: keeping summary passes out of Claude Haiku 5.5's long context prices

**Problem.** A research assistant on the Claude Messages API receives large pasted documents with every user turn. It runs on Claude Haiku 5.5, which charges long context prices for prompts over 100,000 tokens. The first proposal sets compaction at a token threshold, which summarizes the conversation when the prompt reaches a trigger, to 99,000 tokens.

**Why 99,000 is too close.** Anthropic's October 21, 2026 test on Claude Haiku 5.5 added 10,000 tokens with each user turn. The input for the summary was the prompt that reached the trigger plus 44 more tokens, and it exceeded the trigger by up to 7,269 tokens. A similar overshoot on 99,000 gives 106,269 tokens. Since the summary and the reply are each priced on their own prompt's size, that summary would pay the higher rate regardless of the size of the reply's prompt.

**Options with measured costs.** The test used 45-request sessions, a 5,000-token system prompt, no tools, `medium` effort, the 5-minute cache and list prices:

- Leaving compaction off cost $0.729 USD per session.
- The default trigger of 150,000 tokens cost $0.272 USD.
- A 90,000-token trigger cost $0.082 USD.
- A 50,000-token trigger cost $0.075 USD.

**Decision.** Use 90,000. It captures nearly all of the measured saving, and 50,000 improves on it by $0.007 USD per session.

**Follow-up.** The measured overshoot belongs to 10,000-token turns of filler text. If the assistant's documents are larger, check prompt sizes in the `usage` fields and lower the trigger when summaries approach 100,000 tokens.